**Cost levers on the Claude API are free wins, right? No slowdown?**

Not all of them. Several Claude API cost-reduction techniques trade added latency for lower cost, and three are the most obvious cases. The Batch API defers non-interactive work to an asynchronous queue, and a synchronous chat experience cannot absorb its 24-hour window. Deferral through `tool_search`, where tool schemas marked with `defer_loading` are found by a search step, adds latency as well. Code execution round-trips, such as using the Files API plus a sandbox to process tables and PDFs, also add time. These three are the clearest examples rather than a complete list. If a user is waiting on the response, skip the Batch API and weigh the delay of the other two against their savings.